`uv` is the tool that the anthropic-sdk-python repository, home of the Anthropic SDK for Python, uses to manage dependencies. The repository's CONTRIBUTING.md gives the reason: `uv` automatically provisions a Python environment with the expected Python version. A contributor can set it up with the bootstrap script:

```sh
$ ./scripts/bootstrap
```

The other route is to install `uv` manually and then run:

```sh
$ uv sync --all-extras
```